**Keeping `high` effort after editing only the model ID**

Changing a request's model from Claude Opus 5 to `claude-opus-5-6` and nothing else moves it from `high` effort to `medium`, if no effort was ever specified. Claude Opus 5.5 and Claude Sonnet 5.6 share that `medium` default. These three models always think and reject thinking budgets with a 400, so a developer who wants the `high` level has to ask for it by name. The Messages API field for this is `output_config.effort`:

```json
{
  "model": "claude-opus-5-6",
  "max_tokens": 16000,
  "output_config": {"effort": "high"},
  "messages": [{"role": "user", "content": "What is 27 * 453?"}]
}
```